**Q: Two things worry me about running an agent built on the Claude Agent SDK: it might run a destructive shell command, and I'd have no record of which tools it used. Can one feature handle both?**

Hooks handle both. A hook is a callback function that the Claude Agent SDK runs in response to an agent event, such as a tool being called. For your first worry, a hook can block dangerous operations before they execute, including destructive shell commands and unauthorized file access. For your second, a hook can log and audit tool calls, whether you want the record for compliance, debugging, or analytics. The `PreToolUse` event fires before a tool call, so it suits blocking, and `PostToolUse` fires after a tool call succeeds.